**`availableModels` in Claude Code**

`availableModels` restricts which models Claude Code users can select for the main session, subagents, skills and the advisor. It is an array of model aliases or IDs, and it is unset by default, so every model is available. This example allows only Sonnet and Haiku models to be selected:

```json
{
  "availableModels": ["sonnet", "haiku"]
}
```

With the default prefix matching of entries, the Default model option can still resolve to a model outside the list. `enforceAvailableModels` is the setting for restricting the Default option too.